**My MCP server challenged a request halfway through a session. I re-authorized in the MCP Inspector web UI, but the action didn't run again. A colleague on the CLI says his goes through by itself. Bug?**

Both of you are seeing intended behavior. A mid-session challenge is when a server that you are already connected to refuses a single request and demands authorization. The MCP Inspector's clients differ in what follows: once authorization completes, the CLI retries the refused request automatically, whereas the web client asks you to retry the action. So in the browser, repeat whatever you were doing after the sign-in finishes. Your colleague's CLI handles that step without being asked.